**Up to 5 years: retention of rated conversations**

Up to 5 years is how long Anthropic keeps a conversation in its secured back-end after a user of one of its commercial products, such as Claude for Work, rates it. What is kept is the whole related conversation, along with its content, model settings, conversation preferences and custom styles. One exclusion applies: raw connector content is not part of the data, although text copied directly into the chat may be. The action that triggers this storage is giving feedback with the thumbs up/down button.